**Q: A lot of the pages I need build their content with JavaScript. I'm guessing the Tavily plugin for Claude Code can only read plain static HTML?**

It is not limited to static pages. The plugin's listing in the Claude marketplace says that Tavily extracts clean content from URLs and names JavaScript-rendered pages as included. Extraction is one of two related abilities that the listing describes. The other is web search with LLM-optimized results, meaning results tuned for a large language model to use. When you don't yet have an address, search is the fit. When you already have one, a prompt such as "extract the content from this URL" asks for that page's content.